`status` is one of the key Xero fields listed by the month-end-prep skill in Anthropic's Small Business plugin. It takes the values `AUTHORISED` (approved but unpaid), `PAID`, `DRAFT` or `VOIDED`, and drafts are left out of the close. The skill also reads `contact.name` for the supplier or customer, `total` for the document total, `account_code` for the general ledger account on each line item, `line_item_cardinality` for the number of lines (above 1 means a split), `has_attachments`, and `is_reconciled` on bank lines.